**Checkable-fact criteria**

A checkable-fact criterion is a line in an eval rubric that claims something true or false about the world, for example "the API returns field X". The rubric is the set of criteria for grading a Claude-powered app's outputs, and it is as prone to hallucination (invented detail) as any other generated text. Such a criterion is therefore worth confirming against docs or code before it is baked into the grader.